`/author-commerce-evals`, a command of the commerce-builder Claude Code plugin in anthropics/commerce-agents, takes an argument described by this hint:

```
argument-hint: "[design | author | ci | a flow or dataset name]"
```

With `design`, Claude runs Steps 1 to 4: fix the case schema, build the runner, author the first cases, and then run, gate and iterate. With `author` it runs Step 3 alone, and with `ci` it runs Step 4 alone. The name of a flow or dataset is also accepted. When the job is unclear, the command tells Claude to ask.